**An instruction after tool results goes unheeded**

An inventory agent for a chain of bike shops runs on Claude Opus 5.6 through the Claude API. After the stock-lookup tool returns its results, the application inserts a system message telling the agent to list backordered parts separately. The agent's reply overlooks it. The developer has tried repeating the instruction in capital letters.

There is a specific pattern for this symptom. If Claude Opus 5.6 ignores a system message that follows tool results, open that message with an introductory line, and put the instruction after it.

Moving the instruction into the system prompt partway through the conversation is not a safe alternative. With Claude Opus 5.6, editing the system prompt mid-conversation can fail the prefix check and return a 400 error, so instructions for a conversation in progress belong in a new message.